**The weather server's work shows up in a separate trace**

A sailing-trip planner lets Claude look up marine forecasts through an MCP tool server that the same team runs. The server records its own OpenTelemetry spans, but they land in a trace of their own, away from the planner's request.

While the Anthropic SDK calls an MCP tool, the SDK's tool span is the current span. If the MCP client library passes the trace context to the server in `_meta`, and the server reads it, the server's spans can join the planner's trace beneath that tool span.

Whether the client passes it depends on the library. The Python `mcp` package does from version 2.0, and so does the C# `ModelContextProtocol` package. The TypeScript, Go, Java, Ruby, and PHP MCP SDKs don't do it on their own. For a Python planner, check that `mcp` is 2.0 or later and that the forecast server reads `_meta`.